A project choosing a platform and a Claude model for sandboxed data analysis through the Messages API can pick any model on four platforms. Claude Platform on AWS supports the capability, as does the Claude API itself. So do Microsoft Foundry (hosted on Anthropic) and Claude Models on Google Cloud (Anthropic managed). The capability, which covers Bash commands and file operations in a container, is the code execution tool, and it is available on every model.